Among its core notes, the zoom-video-sdk-react-native skill in the partner-built Zoom plugin for Claude sets a firm rule about tokens: "JWT generation must stay backend-side." For a React Native app built with `@zoom/react-native-videosdk`, this means that the JWT for Zoom Video SDK is created on the backend rather than inside the mobile app. The skill's description names backend JWT token flows as part of its scope.